**Q: Local MCP server won't start in Claude Code. Its settings have `%NAME%` in a path, and the message tells me to write the full path. Why?**

The variable was left unexpanded, meaning `%NAME%` stayed as literal text and was not replaced by a value. Claude Code 2.1.359 (January 5, 2027) changed how local MCP servers handle this. In some cases where their settings hold an unexpanded variable such as `%NAME%`, the server does not start, or a search-path entry is skipped.

Follow the message: replace the variable in the server's settings with the full path. The change applied only in some cases, so another local server whose settings hold such a variable may still start.